An engineer debugging a code review bot assumes that the Claude API compares each prompt with earlier ones, notices which opening parts never change, and stores them by itself. The bot's style guide has been identical for weeks, yet it is never read back.

Reads in Claude prompt caching work differently. On each request, the system calculates the hash of the prefix ending at the breakpoint (the block marked with `cache_control`) and looks for a matching entry. When there is none, it steps back a single block at a time and tests each earlier position's prefix hash against the cache. This search is called the lookback.

The lookback hunts for entries that previous requests wrote, and writes happen only at breakpoints. Unchanging text behind the breakpoint is not detected and cached on its own. The bot had marked the changing diff, so the engineer should move `cache_control` to the style guide's final block.